**Moving from an API key to Workload Identity Federation with no downtime**

*Our production service calls the Claude API with a static key. We want short-lived federated tokens, but an outage isn't acceptable. What sequence is safe?*

Keep the key until federation is proven, in four steps:

1. Set up Workload Identity Federation alongside the key. Confirm that the federation rule (the conditions a JWT must match) matches your workload's token, and leave `ANTHROPIC_API_KEY` set.
2. Run `ant auth status` inside the workload. The key still wins, since it ranks above federation.
3. Unset `ANTHROPIC_API_KEY` wherever it is injected: CI secrets, container environment and shell profiles. Run `ant auth status` again to confirm that federation now wins.
4. With the workload running on the federated token, delete the key on the Claude Console's API keys page, `platform.claude.com/keys/api-keys`.